Choosing a Claude model does not have to end with one winner that handles everything. A developer building on Claude Platform can instead run two models together, one that costs less and one at the frontier of capability, and divide the work between them. This pairing of a lower-cost model with a frontier model is called a multimodel strategy. It sits alongside single-model selection as another way to balance intelligence against cost in an application.